**Pushed authorization request: what it is for**

A pushed authorization request, sent as `POST https://auth.claude.com/v1/oauth/par`, delivers a customer approval's details from your back end to `auth.claude.com` rather than through the browser. Linked billing, in beta under Claude Platform OAuth, uses it after the customer clicks the link button. The response includes a `request_uri`, so the URL that the browser is redirected to needs only two query parameters:

```python
query = {"client_id": CLIENT_ID, "request_uri": response.json()["request_uri"]}
```

In this Python line, `response` is the result of the POST and `CLIENT_ID` is your app's client ID.